A budget officer installs an add-on package in Claude Desktop that is supposed to pull figures from a reporting server. The package shows up, but its link to the server never connects in Chat.

In Claude for Government, the package is a plugin, and the link inside it is a connector. The **Member-added connectors** setting governs connectors delivered inside plugins in Claude Desktop (version 2.2553.0 or later), and its default is **None**. A plugin's connector can connect only under **Any connector** or when it is listed under **Only these**. For Chat and Cowork, it must be listed by server URL. Her administrator opens **Config** in the admin portal, finds the **Connectors** card under **Integrations**, selects **Only these**, and adds the server URL to **Allowed connectors**. The setting takes effect once the agency has the **Claude Code** section on the Config page.